A design student on a library computer can't install software. She has written notes on how her class project's page should look on phones and desktops, and she wants starter code to learn from.

Anthropic's October 10, 2025 article "Build responsive web layouts" presents Claude.ai for this case. It describes Claude.ai as a browser-based interface, accessible from any browser, with no installation required. A developer pastes layout requirements and receives complete responsive HTML/CSS with proper viewport configuration and media queries, the CSS rules that adjust styles by screen width. The article recommends it for learning responsive patterns and for generating boilerplate, meaning standard starting code. The student would open Claude.ai, paste her notes and adapt the returned code to her project. For refactoring layouts in large codebases, the article points to Claude Code instead.